**A note to a teammate running their first Claude eval**

Priya,

You asked what stands between a finished eval script and the first real run. By an eval I mean three parts: the input cases, a runner that sends each case through our Claude-powered app, and a grader that scores each output.

Start with the eval audit checklist in the Claude API skill, and do it before any paid call. It takes minutes and catches most wiring bugs, which would otherwise cost us a full pass. Keep your write-up of the findings short and put the worst problem at the top.

The check I never skip uses two control inputs. The oracle is the reference answers, or an input that has to pass. The null is empty output or one constant answer. Send both through the whole path, runner and grader together. You want about 100% from the oracle and about 0% from the null.

Next, tell the app's owner what you plan to run and wait for a yes. One line is enough:

> N cases × R reps on `<model>`, ~Z minutes

A rep is one repetition of a case. Z comes from the pilot, the first run on M cases, timed end to end. Multiply its wall-clock time by N/M. A pilot of 8 cases that took 6 minutes points to 6 × (120 / 8) = 90 minutes for 120 cases. Don't write down a number from intuition.

If the owner asks about cost or names a budget, the one-liner gives way to a real estimate. Build it from the `usage` values on the pilot rows and nothing else. Surveys of old logs and dataset medians routinely miss by 2-4×, because they don't reflect the mode flags, cache state, agentic turn count or retries of the eval itself.

Tomás